"Claude for Security Leaders: Cyber 101 Virtual Workshop with Tenex," a session from Anthropic and Tenex, is aimed at security leaders and practitioners who are new to using Claude for security work. The listed audience includes people in six areas: security operations and incident response; application and product security; cloud and infrastructure security; identity and access management; vulnerability management; and governance, risk and compliance.